Footnotes under the charts on a city's budget portal are set in tiny type. A civic-data project first tried enlarging the whole page, which shifted the layout under the agent's feet.

Two members of Claude's browser use tool (`browser_toolset_20260801` in the Messages API `tools` array) cover this. `screenshot` captures the viewport and returns an `image` block; its only input is an optional `tab_id`. `zoom` returns a cropped, upscaled `image` of one rectangle, which suits small text or controls. Its `region` is `[x0, y0, x1, y1]` in viewport pixels, and `tab_id` is again optional:

```json
{ "region": [40, 610, 520, 700] }
```

Your application's executor, the code that carries out each call in your own browser, does the capture and the crop. It should also validate the coordinates against the viewport, because the API doesn't enforce input bounds. Both members require an `image` block in their result.